**The multi-turn query loop of the TypeScript MCP chatbot client**

Answering one question with Model Context Protocol (MCP) tools can take several Messages API requests, so MCP's TypeScript client tutorial (SDK 2.0.0 or higher) uses a bounded loop, `for (let turn = 0; turn <= MAX_TOOL_TURNS; turn++)`. Before it starts, the user's query joins the conversation history in `this.messages`. Every turn calls `this.anthropic.messages.create` with `model: ANTHROPIC_MODEL` (`"claude-haiku-5-5"`), `max_tokens: MAX_TOKENS` (10000), `system: SYSTEM_PROMPT`, `messages: this.messages` and `tools: this.tools`, then collects the text:

```typescript
for (const block of response.content) {
  if (block.type === "text") finalText.push(block.text);
}
```

This logic lives in the `MCPClient` method `processQuery(query: string)`.